If a plant cannot build a job as the customer specified it, a price is produced only on an explicit override, and the constraint that disqualified the job goes on the exclusions list. If the inquiry was merely scored while answers were pending, the estimator's go-ahead is enough, provided the open questions appear on the assumptions list. The intake form signals the first case with `hard_disqualifier_stopped` set to true and the second with `recommendation_provisional` set to true, and the quote-build skill in Anthropic's Claude for Manufacturing plugin tells Claude how to act on each.